Role names ending in `ingest` and `read` mark the writing and reading sides of customer-owned storage on Amazon S3, a part of Enterprise Frontier Safeguards (beta). Through `ingest`, Anthropic writes your Sealed Safety Data under `slab/` and `media/`, with `kms:GenerateDataKey` and `kms:Decrypt` on your bucket's KMS key. Through `read`, Anthropic reads under `slab/`, `media/`, and `slab-manifest/` and lists those three prefixes. On the key, `read` holds `kms:Decrypt` alone.